**prepare-client-meeting**

`prepare-client-meeting` is a skill in the Wealthbox plugin for Claude, a collection of advisor workflows for Wealthbox CRM. It creates a briefing for an upcoming meeting with either a client or a prospect. The briefing is concise and decision-ready, and the skill produces it by synthesizing the complete client relationship across connected systems.